# Briefing: what a commerce-agents merchant backend reports, and what it leaves empty

`MerchantBackend`, in Anthropic's commerce-agents repository, translates a store's systems into the records the merchant agent reads. Some figures are derived by rule, and some are left empty on purpose.

**Missing figures.** The repository's backends guide is direct: "Never return a stand-in zero." A figure the platform cannot supply comes back as `None`, with a short note explaining why.

- In the business snapshot, traffic, conversion rate and average order value are `None` when unavailable, and the note says which are missing.
- A metric series that cannot be supplied is returned empty, with a note.
- A campaign's spend or revenue is `None` when the channel does not report it.

**Derived figures.** A platform with no object for inventory alerts or order issues has them derived from stock and orders, limited to the kinds the backend can compute. For a product family (a record with options whose purchasable combinations are variants), portal stock is the total across variants. The portal price is the lowest variant price, sold out or not, so a size selling out does not look like a price move. The storefront differs: its "from" price follows the lowest in-stock variant, and the family counts as in stock while any variant is.

**Context fields.** The pricing context supplies the portal's per-variant price range, and its `min_price_basis` tells whether the price floor is the item's cost or a store rule. Store-wide gaps go in the merchant context's `limitations` list, each entry giving a source and one clause. The retail merchant example returns two: a 90-day order history, and an email channel that reports no revenue.